**The prompt to join at signup**

A staff member who signs up for Claude with an address on the employer's email domain may be prompted to join the employer's Team or Enterprise organization. Admins should be aware of the cost effect: if all purchased seats are already in use, the person joining can add a paid seat automatically, just as someone arriving through an invite link can. The feature behind this signup prompt is called organization discovery.